# Questions and answers: scheduled reads of Security posture activities

These answers concern an integration that copies Security posture activities from the Claude Compliance API Activity Feed into a security information and event management (SIEM) system. It runs a frequent read over the past 4 hours and a daily re-read over the past 15 days.

**What does a frequent run request?**
It calls `GET /v1/compliance/activities` with `activity_types[]=org_security_control_attestation_updated`, `created_at.gte={now - 4 hours}`, `order=asc` and `limit=5000`. Each activity in the page's `data` is stored unless its `id` is already stored.

**How does it reach the next page?**
If `has_more` is true, it repeats the call with the page's `last_id` passed as `after_id`. With `order=asc`, that returns newer activities. The run finishes when `has_more` is false.

**Can `created_at.gte` be recalculated for each page?**
No. Work it out at the start of the run, in UTC and URL-encoded. All pages in a run use identical filters and the same `order`.

**When can old `id` values be purged?**
Record the start time of each daily re-read that completes. An `id` becomes removable only if it was stored more than 16 days earlier than the most recent of those start times.

**The daily re-read last completed a run that started three days ago. Where does the next one begin?**
More than a day has passed, so set `created_at.gte` to 15 days before that recorded start. If the start was 2026-11-20T02:00:00Z, the value is 2026-11-05T02:00:00Z.

**What if no daily re-read has been recorded yet?**
Pick a `created_at.gte` as far back as you need. Activities stay in the feed for 6 years.